On Claude Models on Google Cloud (Anthropic managed), a model's ID is its Claude API ID with no edits. The rule covers Claude 4.6 and later models, and it equally covers earlier ones. An earlier model with a snapshot date keeps the hyphen before that date, so the `model` field in the request body looks like this:

```json
{ "model": "claude-haiku-4-5-20251001" }
```